Working on an office network, a systems administrator runs a single trial task against a Claude model and gets a connection failure where she expected a verdict.

The support-desk runbook in the GitHub repository anthropics/single-agent-loop-kit explains how to read the output of its eval runner:

```bash
python3 evals/run_eval.py --variant probe --only t08
```

One line ending in `pass` or `FAIL` means the model answered. A line with `ERROR` means the call did not go through, and the message says why; she has to sort that out before going on. `APIConnectionError` means the request never left her machine, because a firewall, a proxy or Claude Code's sandbox is blocking `api.anthropic.com`. If she runs Claude Code with sandboxing on, she must allow that host, or the eval runs it launches will fail the same way.